Claude Sonnet 4 is the model that Avishay Bikowsky, Product Manager at Qodo, credited with enabling Qodo to deliver exceptional results. Qodo uses Claude to review, test and validate code. In Anthropic's customer story, Bikowsky named two contributions from the model: it identified high-impact code suggestions aligned with company engineering policies, and it described code changes accurately in ways that accelerate reviewer comprehension.